Anything that differs from the recommendation gets flagged as drift by a home-made checker at a boat-rental marketplace. It now nags the team about settings that they deliberately tightened, right alongside those left too loose.

The Claude Compliance API already reports the direction of the difference. In the Security posture results, three `status` values on automatic controls compare the current value with the recommended one:

| `status` | Current value | `rating` | On the page |
| --- | --- | --- | --- |
| `exceeds_baseline` | Stricter | `passed` | Passed |
| `matches_profile` | Equal | `passed` | Passed |
| `review` | Looser | `failed` | Failed |

The checker should flag `review` and leave the other two alone. Comparing `current_value` with `desired_state` is a poor substitute, since both are English display text whose wording can change. Despite the similar name, the status `review` has no relation to `review_due`, an attestation state meaning that a sign-off's end date has come.